**Hook progress or response with no start message (TypeScript Agent SDK)**

Seeing progress from a `PreCompact` hook without any earlier start message is expected behavior in the TypeScript Agent SDK. For some hook events, including `PreCompact`, `PostCompact`, `Notification`, and `SessionEnd`, a command hook that runs for more than a second triggers an `SDKHookProgressMessage` as it produces output. An `SDKHookResponseMessage` comes from Claude Code only when a background-running hook finishes. The message these events always lack is `SDKHookStartedMessage`, and enabling the `includeHookEvents` option of `query()` does not change that.